**Q: What's actually inside a .mcpb file?**

A: It is a zip archive. An MCPB bundle holds a local MCP server in installable form, and the build-mcpb skill in Anthropic's mcp-server-dev plugin lays out its contents like this:

```
my-server.mcpb              (zip archive)
├── manifest.json
├── server/
│   ├── index.js
│   └── node_modules/
└── icon.png
```

The `manifest.json` file carries the identity, entry point, config schema and compatibility information. The `server/` directory holds your MCP server code, here `index.js`, along with its dependencies, which are either bundled (as in `node_modules/`) or vendored. An `icon.png` sits at the top level beside the manifest.